**`@.env` as a key value: why the Admin API path needs an allowlist**

`@.env` is an example of a value that the `ant` CLI interprets as a file name, sending that file's contents in place of the literal text. This matters when a platform registers a customer's key for Enterprise Frontier Safeguards (EFS) through the Admin API on Claude Platform, because the values come from the customer. Accept a returned key value only when it consists of letters, digits, `:`, `/`, `.`, `-` and `_`.